**We log `thinking` blocks to debug an agent on Claude Fable 5.1. Could its reasoning between tool calls show up somewhere else?**

No. Claude Fable 5.1 is one of the models on which reasoning between tool calls always appears in thinking blocks. The full set on Claude Platform covers four families:

- Claude Fable 5, 5.1, and 5.2
- Claude Mythos 5, 5.1, and 5.2, plus Claude Mythos Preview
- Claude Opus 4.7, 4.8, 5, 5.5, and 5.6
- Claude Sonnet 5.5 and 5.6

This rule is about location, and it doesn't promise reasoning at every step. A request that only processes tool results can skip thinking at any effort level, so some steps in your log may have no block.